Zoom for Claude's tool list on the Claude marketplace includes four tools named for finding meetings and their materials: `search_meetings`, `recordings_list`, `get_meeting_assets`, and `get_recording_resource`. Three more tools sit alongside them: `search`, `search_describe_capabilities`, and `ask`. The connector's description says it searches Zoom meetings in natural language, retrieves meeting assets, and accesses recording-specific resources such as transcripts and playback links.